**Resumable Messages and message threads**

Resumable Messages is a Claude Messages API feature that continues a long response from the point where it stopped, using a resumption token. Message threads address a separate concern, the time to first token for long-running agents. With message threads, each request sends only the new messages, which gives a faster time to first token, especially in long conversations.